Ravi ported his team's code-review bot from TypeScript to Python. He kept the error handling he knew and put the response loop in `try`/`except`, but failed responses now pass by with no alert.

The two Agent SDK languages differ here. In TypeScript, the loop over `query()` yields an error result on the last response and then throws. In Python, `receive_response()` on a `ClaudeSDKClient` yields the error result and raises nothing, so his `except` block never runs for it.

He checks the `subtype` of the `ResultMessage`, the message that ends each response, with `client` as his open `ClaudeSDKClient`:

```python
async for message in client.receive_response():
    if isinstance(message, ResultMessage):
        if message.subtype != "success":
            print(f"Response ended with {message.subtype}")
```

One value he may see there is `error_during_execution`.